**Quick check on the `key` action in the Claude Messages API's `computer` toolset: capitalization of key names doesn't matter, right? And which names can I expect to work?**

Right, key names in the `key` action are case-insensitive, so "Escape" and "escape" name the same key. The common names that are supported include "Return", "Tab", "Escape", "Delete" and "BackSpace", the arrow keys "Up", "Down", "Left" and "Right", and the navigation keys "Home", "End", "Page_Up" and "Page_Down". The two page keys are written with an underscore. A name goes in the `text` field of `ComputerKeyInput`, either alone or after modifiers joined with "+", as in "alt+Tab".

```json
{ "text": "Page_Down" }
```